**Q: Create button won't click on the New scheduled task page in Claude Code. Why?**

The form is missing something. Hover over the unavailable **Create** button and it shows what is still needed. This applies to the full-page **New scheduled task** form for Claude Code cloud scheduled tasks, the research preview feature formerly called routines.

Once the form is complete, clicking **Create** opens the task's detail page. If you chose an **API** trigger, which lets an HTTP request start the task, an **API token** dialog also opens after you click **Create**. Copy the token from that dialog right then, because it is shown only once.